**What a key tied to the whole organization can't do in Terraform**

Broader scope doesn't mean broader access for personal keys and service account keys in the Anthropic Terraform provider. On the Claude API, one that's scoped to the organization rather than a single workspace is barred from service accounts, workspace service accounts and federation resources. It handles workspaces only if the user or service account behind it has the admin organization role. Claude Managed Agents resources, like agents and vaults, are also blocked until the provider block names a workspace through `workspace_id`.